**Q: I've written plenty of Kotlin services. What error-handling habits are recommended for an MCP client that calls Claude?**

Four general practices apply to a Model Context Protocol (MCP) Kotlin client. Use Kotlin's type system to model errors explicitly. Wrap external tool and API calls in `try-catch` blocks wherever exceptions are possible. Make error messages clear and meaningful. Handle network timeouts and connection issues gracefully.

The tutorial client's chat loop applies the second practice around `processQuery`, its function that calls Claude and the tools:

```kotlin
try {
    val response = processQuery(message)
    println("\n$response")
} catch (e: Exception) {
    println("\nError: ${e.message}")
}
```

One case falls outside `try-catch`: a failing MCP tool answers with the `isError` flag instead of throwing, so check `result.isError` on each tool result as well.